**The Claude Code testing workflow**

Claude Code's workflow for adding tests to uncovered code has four steps, shown here for a Swift notification service.

1. Identify untested code:

```text
find functions in NotificationsService.swift that are not covered by tests
```

2. Generate test scaffolding:

```text
add tests for the notification service
```

3. Add meaningful test cases:

```text
add test cases for edge conditions in the notification service
```

4. Run and verify:

```text
run the new tests and fix any failures
```

Adapt the file and service names to your own project.